Service accounts and federation in a Claude Console organization are managed only with a token that has the `org:admin` scope. That token is short-lived and acts as a person or a service account. The organization's other admin credential, the Console Admin API key, can call the Admin API for tasks such as managing workspaces, but service accounts and federation are outside what it can manage.